Claude can know the current git status, the TODO list or environment details from the first moment of a Claude Code session, with nothing pasted in by hand. A script such as `git status --short && echo '---' && cat TODO.md` runs whenever a session begins or an existing one resumes, and its output becomes part of the conversation context. The hook event that provides this is SessionStart.